**Where the real error is after Claude Code exits with a non-zero code**

When the `claude` process dies with a non-zero status under an IDE extension or Agent SDK application, the explanation lives in what the process itself printed. The launching program, called the wrapper, adds that output to its message if it captured some; if not, the wrapper's logs hold it. An exit code such as `1` is not enough to diagnose anything. The wrapper's message for this situation is `Claude Code process exited with code N`.